**`UploadFaxFiles` and `SendEFax` (Zoom Phone API)**

`UploadFaxFiles` and `SendEFax` are two POST operations in the Fax tag of the Zoom Phone API. The first uploads a fax file and the second sends a fax. As listed in the Phone reference of the partner-built Zoom plugin for Claude, the upload path has no `/phone` prefix, whereas the send path does have it.

```
POST /fax/files             UploadFaxFiles
POST /phone/fax/documents   SendEFax
```